**Answering the same server question without a dialog**

Every time Hana asks Claude Code to file a task, her team's tracker server pops up a dialog asking for the project name. She types the same answer dozens of times a week and has started keeping it on her clipboard.

Those dialogs are elicitation requests. With elicitation, a Model Context Protocol (MCP) server asks the user for structured input mid-task, and Claude Code displays an interactive dialog in the terminal and returns the response to the server. The dialogs appear automatically whenever a server requests them.

The Claude Code feature for Hana's case is the `Elicitation` hook, which auto-responds to MCP elicitation requests without showing a dialog. If she sets up an `Elicitation` hook to respond to the tracker's request, the server gets its answer from the hook and she no longer fills in the form herself.